# Decision guide: manual or automatic resuming in the Claude SDK

Resumable Messages (beta, header `resumption-2026-10-08`) lets a paused Claude API turn continue from a resumption token. With the SDK, either your code resumes the turn or the SDK does. The two helpers affected are the tool runner and the thread helper, which works with message threads.

**If you resume turns yourself:** expect a tool runner to stop when it hits `max_tokens` or the server timeout. On the thread helper there are two ways forward. You can create a new tool runner on the thread, or you can send a request that has no messages. The helper supplies the token in both cases.

**If the SDK resumes automatically:** the tool runner and the thread helper both continue the turn without your involvement. Plan for two outcomes:

- The turn reaches your limit or has no token. It comes back as it stands, with any unfinished block in `incomplete_content`, and `content` may be empty.
- A resuming request fails. The call gives you that error and no token, so the turn has to be started over.

**If automatic resuming is out of reach:** it does not cover token counting, the Message Batches API, or requests that set `thread` (`Thread` in C# and Go) without the thread helper. A thread-based application that wants automatic resuming therefore needs the helper.

**If you need a fallback:** the SDK's fallback middleware is ruled out in both modes. It returns an error for any request that enables Resumable Messages, and it is incompatible with automatic resuming. Choose server-side fallback where that is available. Under automatic resuming, a turn can fall back on the server only on its first request.